Which documents should a Claude customer read to learn the terms for this program? The answer is its own agreement with Anthropic, for instance the Service Specific Terms, the Commercial Terms of Service, or the Internal use only terms. Availability rests on that agreement. The customer should also note the release status, because Enterprise Frontier Safeguards (EFS) is in beta.